Token counting on the Claude API does not use prompt caching, the feature that cuts cost and latency on repeated prompts by caching prompt prefixes. The `messages/count_tokens` endpoint produces its estimate with no caching logic involved. You may include `cache_control` blocks in a counting request, but caching itself happens only when a message is actually created.